A developer supporting a legal department is asked to find the file behind the team's vendor lookup, and she needs a map of the folder. The README of Anthropic's Legal Productivity Plugin lays out `legal/` like this:

```
legal/
├── .claude-plugin/plugin.json
├── .mcp.json
├── README.md
├── commands/
│   ├── review-contract.md
│   ├── triage-nda.md
│   ├── vendor-check.md
│   ├── brief.md
│   └── respond.md
└── skills/
    ├── contract-review/SKILL.md
    ├── nda-triage/SKILL.md
    ├── compliance/SKILL.md
    ├── canned-responses/SKILL.md
    ├── legal-risk-assessment/SKILL.md
    └── meeting-briefing/SKILL.md
```

In that layout, `commands/` holds five command files, named after the plugin's slash commands, so `vendor-check.md` is the one she wants. The `skills/` directory has one `SKILL.md` per skill, each in a folder bearing the skill's name. Alongside the two directories are `.claude-plugin/plugin.json`, `README.md` and `.mcp.json`, the file where tool connections are configured. The folder belongs to the anthropics/knowledge-work-plugins repository on GitHub.